Failing outright, instead of continuing without memory, is how a self-hosted Claude Managed Agents worker treats one kind of incomplete work item. Three conditions lead there: the worker has memory support enabled, the session has memory stores attached, and the work item arrives missing a particular value. That value is the work item's `secret`, written `Secret` in C# and Go. Memory stores in self-hosted sandboxes are currently in beta.